"Claude Tag on-call," an Anthropic webinar about Claude working in Slack, was described as opening with an incident demo. In that demo an alert fires in a Slack channel, and nobody types a prompt. Claude reads the logs, repos and runbooks, then posts a first read with likely causes. According to Anthropic's description, a short instruction is what makes Claude act on its own, and the webinar planned to show that instruction when it rewound through the steps.